**Q: I set up plugins for a sales and data team. Which search keywords does the cowork-plugin-customizer skill list for CRM, wiki, warehouse and call-recording connectors?**

The cowork-plugin-customizer skill in Anthropic's anthropics/knowledge-work-plugins repository maps each of those categories to keywords for `search_mcp_registry`, its tool for searching the MCP directory:

- `crm`: `["salesforce", "hubspot", "crm"]`
- `wiki-knowledge-base`: `["notion", "confluence", "outline", "wiki"]`
- `data-warehouse`: `["bigquery", "snowflake", "redshift"]`
- `conversation-intelligence`: `["gong", "chorus", "call recording"]`

Call-recording tools fall under the category name `conversation-intelligence`. A warehouse search using the mapped keywords looks like this:

```json
{ "keywords": ["bigquery", "snowflake", "redshift"] }
```